# Side by side: Helm, `kubectl apply` and Argo CD for a Claude Enterprise MCP tunnel

All three Kubernetes tools deploy the same tunnel chart. They differ in where the values live and in what pushes the edit to the cluster.

| Tool | Where you edit | How the edit is deployed |
|---|---|---|
| Helm | `values.yaml` | `helm upgrade` |
| `kubectl apply` or Kustomize | `values.yaml` | `helm template`, then apply the output |
| Argo CD | Values in the Application | Manual sync |

Helm upgrades with the recorded chart version and digest. Give it the complete values file, since `--reuse-values` can preserve a route you removed.

```bash
helm upgrade mcp-tunnel \
  oci://us-docker.pkg.dev/anthropic-public-registry/charts/tunnel:<chart-version>@<chart-digest> \
  -n mcp-tunnel \
  -f values.yaml
```

The `kubectl apply` path renders first, from the directory containing `values.yaml`, with the verified version and digest. Kustomize can replace the final command.

```bash
helm template mcp-tunnel \
  oci://us-docker.pkg.dev/anthropic-public-registry/charts/tunnel:<chart-version>@<chart-digest> \
  -n mcp-tunnel \
  -f values.yaml > rendered.yaml
kubectl apply -f rendered.yaml
```

Argo CD needs extra care for a new release, whose chart is set only once the upgrade's checks have passed. Argo CD 3.1 or later takes the chart's digest in `targetRevision`. On older versions, copy the verified chart into a registry under your control with immutable tags, then set the exact version.

Every path ends with watching the rollout. Where Argo CD, `kubectl apply` or Kustomize has no instruction of its own for a task, the Helm instruction applies. The commands assume the default install name, `mcp-tunnel`; an install with a different name substitutes it everywhere.